Back from a month of leave, a developer at a wedding-planning app tries to download the vendor summaries that Claude produced in bulk, and nothing comes down. Her notes say the job ended 28 days ago, which she thought left a day to spare.

She counted from the wrong timestamp. In the Message Batches API, which processes Messages requests asynchronously, results stop being downloadable 29 days after the batch's `created_at` time. The `ended_at` time, when processing finished, plays no part in that deadline.

When a batch behaves unexpectedly, two checks belong early. Confirm that fewer than 29 days have passed since `created_at`. Confirm too that the batch was not canceled: the batch object has a `cancel_initiated_at` field, and a canceled batch ends with status `ended` and might hold only partial results. For future runs, she saves results to the app's database once processing ends.